**One roster entry, many spawns**

A rostered agent in a Claude Managed Agents (beta) multiagent session, meaning one listed in the coordinator's `predefined_agents`, can be spawned many times. Each spawn runs in a thread, a context-isolated event stream with its own conversation history. A lead that has changed some code can therefore send the same review brief to several threads of a single read-only reviewer and receive independent passes. The reviewer's `description` can point this out, as in "Spawn several on the same change for independent reviews."